**If I never set a working directory on a self-hosted worker, what does it use, and does my agent's prompt need to know?**

It uses the current directory. `/workspace` shows up in many samples for self-hosted Claude Managed Agents (beta), but it isn't the default. To choose a location, pass `--workdir` to the `ant` CLI worker or set `workdir` (`Workdir` in Go) in the SDK:

```bash
ant beta:worker poll --workdir /workspace
```

The directory given to `--workdir` must exist before the worker starts. Downloaded skills go to `<workdir>/skills/<name>/`.

The prompt matters whenever the directory is something else. Anthropic's cloud sandboxes keep skills and repositories in `/workspace`, so with a different working directory you should update the agent's system prompt to let Claude locate the skill files.